**When Claude Code keeps the derived project name**

If Claude Code still stores transcripts and auto memory under the folder name built from your working directory path, check the custom name you supplied. It must be between 1 and 64 characters, made only of letters, digits, hyphens, and underscores, and it can't be a Windows device name like `con`. Check where you defined it too: a settings file's `env` block doesn't work, because Claude Code reads the value a single time, at startup, from the launching shell's environment. These rules govern `CLAUDE_CODE_PROJECT_DIR_NAME`, which also needs `CLAUDE_CONFIG_DIR` and v2.1.234 or later.